The account-wide exception is the only AWS organization policy exception with which Anthropic has seen **Test setup** pass. **Test setup** is the Claude Console check for Enterprise Frontier Safeguards (EFS, beta) customer-owned storage on Amazon S3. A narrower exception should be enough if it allows `sts:AssumeRole` and `sts:SetSourceIdentity` from Anthropic's IAM roles starting with `anthropic-storage-broker-` or `anthropic-review-broker-`. The test never tries the `review` role, so passing it doesn't show that `anthropic-review-broker-` is covered.